Hana leads a small engineering team, and a colleague has circled the cheapest row in their model comparison and called the decision made. A worked case shows why the cheapest row isn't automatically the winner.

In Claude Academy's August 2026 demo eval, the fictional consultancy Meridian set an accuracy floor of 90%, the share of cases a model had to get right before shipping. Claude Haiku 4.5 had the lowest cost per completed task, $0.0009, but it scored 84% (42 of 50 reports) with that prompt, so it wasn't a candidate. Claude Sonnet 5 and Claude Opus 5 both got 50 of 50, at $0.0020 and $0.0046 per completed task. Meridian picked Claude Sonnet 5, the cheaper of the two that cleared the floor.

Hana's team should cross out rows below their own floor first, then compare costs. Results will differ on newer models.